**How was Claude Opus 5.6 evaluated for safety?**

Pricing tables and model IDs say what Claude Opus 5.6 costs and how to call it, but a different document addresses how the model was evaluated for safety and what decisions were made about deploying it. Someone reviewing `claude-opus-5-6`, released December 21, 2026, and wanting those two topics should go to anthropic.com. Anthropic publishes the safety evaluations and deployment decisions there in the model's system card.